**Lineage of the code execution tool types, oldest to newest**

The code execution tool, which lets Claude run code in a sandbox through the Claude API, is selected by a dated `type` string. Reading four of those strings in order shows what each step contributed.

**`code_execution_20250522`** runs Python only. It is not one of the three current versions, and Anthropic provides an upgrade path from it to the latest one.

**`code_execution_20250825`** opens the current set with Bash commands and file operations. Its behavior is uniform across all supported models, which makes it enough for work that needs nothing from the later versions.

**`code_execution_20260120`** builds on that base with two additions: REPL state persistence, and programmatic tool calling, in which code inside the sandbox invokes the request's other tools. On Claude Haiku 4.5 the additions are unavailable. That model accepts this type and the next one, and treats both like `code_execution_20250825`.

**`code_execution_20260521`** keeps the runtime of `code_execution_20260120` unchanged. Its tool description tells Claude that each Python cell in programmatic tool calling has a 90-second wall-clock limit, and Claude can use that knowledge to budget cells that take a long time.

This ordering matters most when an application adopts a new Claude model. Older tool versions carry no guarantee of staying compatible with newer models. The recommended practice at that point is to check which tool versions and which API support apply, then use the newest version that the integration supports.